How good is a score of 80% for a menu-proofreading tool built on the Claude API? The restaurant-software developer who got that number cannot say, because he has never seen what doing nothing would score.

The eval audit check for this is a trivial baseline, a system that makes no attempt to solve the task. A no-op baseline does nothing, and a majority-class baseline always gives the most common label.

```python
def noop_baseline(menu_text):
    return menu_text  # no corrections made
```

He runs the baseline's outputs through the same grader that scores the model. If the baseline lands well above chance, the eval is partly measuring an annotation artifact, meaning a surface pattern such as question length, keywords or option order that earns credit without solving the task. In that case part of the 80% reflects the way the cases were built, and he revises them before comparing prompts.